The condense_part prompt of Anthropic's Clinical Trial Forecast skill lists, in its third cutting step, what Claude deletes from a report part. Out go restatements, background a specialist knows, throat-clearing, meta-commentary, captions longer than one sentence, and any figure whose takeaway is already in another figure. Of duplicated tables, the most complete one is kept. Table rows that carry no weight are dropped as well, and when that happens Claude adds the note "n further trials, listed in the parameter page".